**Turning on zoom for Claude Haiku 5.5 computer use**

*Which flag enables zoom in `computer_toolset_20260801`? Staging implements zoom, but our older production sandbox doesn't.*

There's no flag to set for staging: zoom is already enabled by default in `computer_toolset_20260801`, the toolset that Claude Haiku 5.5 uses for computer use. The environment that needs extra configuration is production. Wherever zoom isn't implemented, switch it off by adding a `configs` value to the toolset entry:

```json
{
  "type": "computer_toolset_20260801",
  "configs": { "zoom": { "enabled": false } }
}
```

In your setup, staging can send the plain `{"type": "computer_toolset_20260801"}` entry, while requests served by the production sandbox carry the `configs` override for as long as that sandbox lacks zoom.